`disable_parallel_tool_use` is a field of `tool_choice` in a Claude Messages API request. Claude can call several tools in one response, which is known as parallel tool use, and setting this field to `True` asks for at most one tool call in each turn. With the Python SDK, given existing `tools` and `messages` lists:

```python
response = client.messages.create(
    model="claude-opus-5-6",
    max_tokens=1024,
    tools=tools,
    tool_choice={"type": "auto", "disable_parallel_tool_use": True},
    messages=messages,
)
```